**Q: I figured a listener in the Email Agent Demo sends every email to the AI first and checks the sender afterward. Is that the order the template uses?**

It is the other way around. The handler template in the listener-creator skill of Anthropic's Email Agent Demo has three steps, and the sender check comes first.

1. Apply a basic identity or sender filter and return early if the email does not match:

```typescript
if (!email.from.includes("example@email.com")) return;
```

2. Classify the email with `context.callAgent()`, the AI analysis method. The template stores the result in `analysis` and returns if `analysis.isUrgent` is false.

3. Act through context methods:

```typescript
await context.notify(`Urgent email: ${email.subject}\n${analysis.reason}`, {
  priority: "high"
});

await context.starEmail(email.messageId);
```

An email from a sender that fails the filter never reaches the AI call.